A sports analytics team is tidying up a match-report agent it inherited. The blurb is outdated, a label names a group that no longer exists, and a previous owner switched off one way of handing work to other agents. The developer would like to fix all three in one call.

A single update in Claude Managed Agents (beta) does it. With the Python SDK:

```python
cleared_agent = client.beta.agents.update(
    agent.id,
    description=None,
    metadata={"team": None},
    multiagent={"type": "multiagent_20261001", "workflows": None},
)
```

Each `None` is sent as null and has a different effect. On `description`, it clears the text. On the `team` key inside `metadata`, it deletes that key while other keys are preserved. On `workflows` inside the `multiagent` block, which governs delegation to other agents, it resets the setting to its default, and that turns dynamic workflows on.